Server-side fallback retries a refused request on another model. For a request refused on Claude Opus 5.6, it can retry on Claude Opus 5.5, in addition to Claude Opus 5 and Claude Opus 4.8. A refused request is one that a safety classifier declined, which produces `stop_reason: "refusal"`. Server-side fallback is in beta on the platforms that support it.